**Decision guide: which method gets JSON out of Claude?**

Four questions narrow the choice for a Messages API integration.

**Must the output match a JSON schema?** On current Claude models, use structured outputs: supply the schema through `output_config.format`, and the JSON is guaranteed to match it.

**Do you want Claude to reason freely around the JSON, or can you change only the prompt?** Prompt-based techniques are the fit here, and they stay useful even though structured outputs exist. Ask for JSON in the prompt and pull it out of the reply with code.

**Will one reply carry several JSON outputs?** With a very long, complicated prompt, searching the string for "{" and "}" no longer isolates each object. Tell Claude which tags belong around each item, for instance one dictionary in `<athlete_sports>` tags and every additional dictionary in separate `<athlete_name>` tags, then collect them with a regular expression. A stop sequence removes text that comes after the JSON. Tags and stop sequences work on every Claude model.

**Are you considering prefill?** Assistant-message prefill is a request whose last message has the assistant role, so that Claude continues from it. Only the legacy Claude Haiku 4.5 (`claude-haiku-4-5`) accepts it. Claude Opus 5.5, Claude Sonnet 5.5, Claude Fable 5.1 and Claude Haiku 5.5 all return a 400 error for such a request, so on those models pick structured outputs or tags instead. Even on Claude Haiku 4.5, prefilling away the preamble removes Claude's chance to do chain-of-thought reasoning before the JSON begins.